Some tools in a greenhouse operator's 4 a.m. seed-reorder agent need approval before they run, and no one is awake to give it. In Claude Managed Agents, nobody streams a scheduled session, so a paused tool call, marked `evaluated_permission: ask`, would wait indefinitely.

The developer writes a handler for the `session.status_idled` webhook and registers its URL in Console. When it fires, the handler lists the session's events and answers every paused call with `user.tool_confirmation`. The default answer is deny; it allows a call only where the operator has supplied a rule.

Async tools add an exception, because that webhook might not come. To cover it, he also runs a timer that lists the events of `running` sessions and answers any paused call found there, making sure that each call is answered once.